**Question: My Claude requests include images, tool definitions and prompt caching. Do I have to strip those out to get batch pricing?**

You can keep all three. The Message Batches API, which runs Messages API requests asynchronously at 50% of standard prices, supports most Messages API features, including vision, tools and caching.

"Most" has specific exceptions. A request inside a batch can't set `stream`, `speed` or `fallbacks`, and it can't set `max_tokens: 0`. It also can't use async tools, which means the wait tool or a `status` on a `tool_result`. Go through your existing requests for those items and remove them before batching. Your tool definitions can stay as long as the request avoids those two async forms.